**Q: We have an OpenSearch domain, an API Gateway behind our own domain name, and a vendor API that copies AWS's Signature Version 4 scheme. It's all SigV4, so the AWS SigV4 connector in Claude Tag should cover the lot, right?**

It covers none of the three. Agent Proxy, which signs requests for the **AWS SigV4** credential type, reads the service and region from the hostname and supports only certain forms.

- An OpenSearch domain endpoint such as `my-domain.us-east-1.es.amazonaws.com` puts the region before the service name, and Agent Proxy can't sign hostnames ordered that way.
- An API Gateway custom domain can't be signed. The host of an invoke URL, like `abc123.execute-api.us-east-1.amazonaws.com`, can.
- A non-AWS API can't be signed, even though it uses Signature Version 4.